"Lesson sequence," the fourth part of an English language arts plan from Anthropic's `k12-lesson-plan-creation` skill, lays out the phases for the lesson's grade band. Every phase where students work (reading, word work, writing, sorting) gets 3 or more look-fors. A look-for names a specific student behavior, explains why it matters for the standard, and says what to do. Every discussion phase gets specific text-dependent prompts rather than generic ones.